**Drafting an upgrade checklist for self-hosted Claude Managed Agents on Compose. We customized `docker-compose.yml` months ago. Does that need a line on the list?**

Yes. An upgrade replaces `docker-compose.yml`, so your customizations are gone from the new release's copy. Two kinds of credential edits need to be carried over by hand:

* Variable names that you added to the `environment:` list of the `cma-server` service. The container gets only the variables on that list, so a missing name means that the value in `.env` never arrives.
* Lines that you added to `x-server-mounts` for credential files, for example:

```yaml
- ./gcp-key.json:/etc/cma-server/gcp-key.json:ro
```

Order matters on your checklist. Make these edits in the new release's file first, and start its stack only afterward.